**Same cycle, less code to own**

Request, tool call, result, request again: an agent on the Claude API that reasons across tool calls repeats this cycle, and a hand-built version must append each full response, match every `tool_result` to its `tool_use` call, and watch `stop_reason`. Building it once shows where thinking appears and what has to be sent back. Developers who would rather not write that code can hand the loop to the tool runner.